**I set a tool to `"ask-session"` and now it's blocked. What happened?**

I was sure Claude Desktop on 3P accepted that value. There's a configuration error showing too.

**Answer:** `"ask-session"` isn't an accepted value. The `toolPolicy` of a managed MCP server, which sets permissions for each tool, takes three values: `"allow"`, `"ask"`, and `"blocked"`. Claude Desktop on 3P reads anything else as `"blocked"` for that tool and reports a configuration error, which matches both of your symptoms. Write `"ask"` in place of `"ask-session"`, as in this fragment of a server entry:

```json
"toolPolicy": { "slack_send_message_draft": "ask" }
```

A misspelled value is treated the same way, so check the rest of the policy for anything outside those three strings.